**All I was given is temporary AWS credentials: a key, a secret and a token. Can Anthropic's Python SDK use them for Claude on Amazon Bedrock?**

Yes. The `AnthropicBedrock` client, which calls the `bedrock-runtime` endpoint, takes the token as `aws_session_token`:

```python
from anthropic import AnthropicBedrock

client = AnthropicBedrock(
    aws_access_key="<access key>",
    aws_secret_key="<secret key>",
    aws_session_token="<session_token>",
    aws_region="us-west-2",
)

message = client.messages.create(
    model="global.anthropic.claude-opus-4-6-v1",
    max_tokens=256,
    messages=[{"role": "user", "content": "Hello, world"}],
)
print(message.content)
```

Explicit keys are optional, since the client can use the default AWS credential providers, such as `~/.aws/credentials` or the `AWS_ACCESS_KEY_ID` and `AWS_SECRET_ACCESS_KEY` environment variables. This example calls Claude Opus 4.6. Models numbered 4.6 or lower don't support the latest SDK's default API version, `2026-10-21`, on Bedrock, so install with `pip install -U "anthropic[bedrock]<2"` and pin the version.